`stream.each` followed by `stream.accumulated_message` is the Anthropic Ruby SDK's full pattern for streamed tool input in the Claude API. Both steps run on one new stream created with `tools:`. The first prints `event.partial_json`, an input fragment, for each `Anthropic::Streaming::InputJsonEvent`. The second prints the parsed `block.input` of each `:tool_use` block.

```ruby
stream.each do |event|
  print(event.partial_json) if event.is_a?(Anthropic::Streaming::InputJsonEvent)
end

stream.accumulated_message.content.each { |block| puts block.input if block.type == :tool_use }
```